**Testing a runner's network limits with a control first**

Verifying that Claude Code self-hosted runners reach only what their egress rule allows takes a before-and-after comparison. Start where the rule doesn't apply and see which network paths respond; this is the control run. Then repeat the same checks with the rule in force, on a throwaway VM or in a freshly started pod. Both passes use one Bash file, the egress check script saved as `egress-check.sh`, which is part of setting up the self-hosted Agent Proxy (public beta).